**Permissions that Anthropic adds to the Microsoft 365 connector**

A permission newly added by Anthropic to Claude's Microsoft 365 connector isn't active until the tenant (the organization in Microsoft Entra) approves it. In the meantime, the feature that depends on it fails with a permission error. Listing your teams, for instance, fails until `Team.ReadBasic.All` is approved. Reconnecting the account doesn't add the permission, because Microsoft shows no consent screen again after the tenant has approved the connector.